**Testing recommended for infrastructure**

When the component under test is infrastructure, Anthropic's Engineering plugin recommends three practices. Load tests put the system under heavy use, chaos engineering injects faults on purpose, and smoke tests confirm basic operation. The plugin's other component types, which are API endpoints, data pipelines and frontend, each have a different list. The infrastructure recommendation is found in the skill called testing-strategy, defined in `engineering/skills/testing-strategy/SKILL.md` in the anthropics/knowledge-work-plugins repository.